An open-source maintainer named Jonah gets contributions from many people, and half his review time goes to pointing out places where a change ignores the project's own guidelines. He would like that check handled before he reads the code closely. Within the PR Review Toolkit plugin on the Claude plugin marketplace, the Code Reviewer agent validates compliance with project guidelines. Its job is distinct from the other five agents, which cover comment accuracy, test coverage, error handling, type design and simplification. For Jonah, Code Reviewer is the one that addresses whether a contribution follows the rules his project has set, and it activates, like the rest of the toolkit, in response to a request.